Deleting the bucket itself is the last, optional step when a Claude Platform organization stops using a draining Amazon S3 bucket for customer-owned storage in the Enterprise Frontier Safeguards (EFS) beta. Removing Anthropic's access comes just before it, and not sooner, because Anthropic needs to look in the bucket before the earlier step can finish. That earlier step, done in the Claude Console or with several Admin API calls, is deleting the storage destination.